**Fresh tabs in my browser start blank, then redirect to a start page. I planned to wait and report the final address for `new_tab`. OK?**

Report the URL the tab was opened at, not one it later redirects to; later results carry the then-current URL. In Claude's browser use tool (`browser_toolset_20260801`), `new_tab` has empty `input`. Your executor opens the tab, makes it active, and returns the full inventory plus exactly one `tab_opened` state change matching the `active: true` entry:

```json
{
  "type": "tool_result",
  "tool_use_id": "toolu_01WvHSbQVV9j5nWGvTmk4vNL",
  "toolset_name": "browser",
  "content": [
    {
      "type": "browser_state",
      "tabs": [
        { "tab_id": "tab-1", "title": "Documentation", "url": "https://example.com/docs" },
        { "tab_id": "tab-2", "title": "Pricing", "url": "https://example.com/pricing" },
        { "tab_id": "tab-3", "title": "", "url": "about:blank", "active": true }
      ],
      "state_changes": [{ "type": "tab_opened", "tab_id": "tab-3" }]
    }
  ]
}
```